There are two ways to start a campaign brief with Anthropic's Marketing plugin. A user can ask in ordinary words to plan, design, or build a marketing campaign, or can type the slash command directly:

```
/campaign-plan
```

Its argument hint reads "<campaign objective or product>", which shows what to supply after the command name. Either route activates the plugin's campaign-plan skill, which is kept in the knowledge-work-plugins repository on GitHub.